Two kinds of callers need access to a new KMS key on an Amazon S3 customer-owned storage bucket with self-created IAM roles, under Enterprise Frontier Safeguards (beta). One is Amazon S3 itself: daily S3 Inventory reports get delivered when the key policy allows it `kms:GenerateDataKey`, matching the policy in your setup file. The other is your set of roles, including any mention of the key in the write conditions of `transcripts` and `review`. Only `media-erasure` is excluded.